**Conversations & SMS for GoHighLevel: an overview**

Conversations & SMS for GoHighLevel is a plugin from MakeBox that appears on the Claude marketplace. Its central purpose is to open any GoHighLevel conversation inside the chat. Once a thread is open, the user can get a summary of all of it, answer by SMS, email or another channel, and leave a comment for the team. The user can also work with saved templates, schedule messages and export a period.

The plugin has two kinds of components. The first is a connector called Makebox Ghl, which connects to mcp.makebox.ai. The second is a set of eight skills, each of which has a name and a description that says what it does and when to use it:

1. comment-for-team
2. export-messages
3. more-gohighlevel-tools
4. reply-in-conversation
5. schedule-message
6. summarize-conversation
7. tidy-inbox
8. use-message-templates

Although the name points to messaging, the listing says that the plugin's reach is wider. It states that users get all MakeBox tools for GoHighLevel, "not only conversations," and it puts the count at more than 700 actions. The areas that it names are contacts, calendars, deals, workflows, invoices, emails, social posts and AI agents, followed by "and more."

The listing also explains how the plan works across this range. In its words, "One MakeBox plan covers all the tools and all MakeBox plugins for GoHighLevel." The same plan therefore applies to the conversation features, to the other tools, and to the other plugins that MakeBox offers for GoHighLevel.